Inside a legal-research tool, a developer has wired two Claude models together by hand: one does most of the work and the other gets called when a homemade rule fires. The glue code keeps growing, and the developer wants to see how Anthropic structures this kind of setup before rewriting it.

Anthropic's webinar "Building on the Claude Platform" walks through two multimodel patterns, the advisor and the orchestrator. These are the two shapes in which Anthropic measured the use of a second model. The webinar is at anthropic.com/webinars/building-on-the-claude-platform-claude-fable-5-and-model-orchestration-patterns.

Multimodel architectures are tradeoffs: they exchange cost for intelligence, and they are narrower levers than prompt caching, which was usually the largest lever in Anthropic's measurements. The developer turns on prompt caching regardless, then watches the webinar to decide whether either pattern fits the tool.